**Q: New to this. With Sosa Governor in Claude Code, can I ask for an audit whenever I want just by typing something like "run SOSA audit"?**

Yes, that is the intended use. The Sosa Governor plugin, which provides SOSA (Supervised, Orchestrated, Secured, Agents) governance, includes a skill called sosa-governor. Its description says it is for on-demand governance audits, compliance checks and reporting. The skill is meant to be used when the user says phrases such as these:

- "run SOSA audit"
- "check compliance"
- "show trust scores"
- "SOSA report"

Your example is the first phrase on that list.